FullEnrich is a plugin listed in the Claude marketplace for business-to-business (B2B) prospecting. With it, a user can find B2B contacts and companies from inside Claude, select some of those contacts, and enrich them with work email addresses and phone numbers. Results can then be exported in either of two formats, CSV or JSON. The listing notes one point about the phone data: the numbers returned can include personal mobile numbers associated with business professionals.